**Q: While auditing our Managed Agents `limited` sandbox I found a token that gets sent to `/v1/claude_code/routines/`. Can I fire off a quick request to see which org owns it?**

Don't send that request. A token used with a `/v1/claude_code/routines/` URL is a Claude Code routine token, and a valid request with it starts a run of the routine.

You can find the owner without calling the API. The token belongs to whichever claude.ai organization owns the routine. Switch to that organization, open claude.ai > Settings > Account (https://claude.ai/settings/account), and read the **Organization ID**, or ask the routine's owner for it. Compare that ID with the ID of the organization that runs your Claude Managed Agents (beta) session to decide whether the token is another organization's key.